**`BetaManagedAgentsAgentCustomToolUseEvent` without `evaluated_permission`**

`BetaManagedAgentsAgentCustomToolUseEvent` is emitted on a Managed Agents session stream in the beta Claude API when the agent calls a custom tool. If the event has no `evaluated_permission` field, no permission decision is shown, and the server may have refused the call. The client runs the tool only once a `session.status_idle` event lists the call's id in `stop_reason.event_ids`. That rule holds even when the idle event takes a long time or never happens.